The briefing guide of the weekly-prep-brief skill, in the partner-built Common Room plugin, includes a rule for the brand new prospect, meaning an account that the rep is meeting for the first time. It calls for full research on both the contact and the account. The guide attaches a reason to this entry in its depth table, which reads "Full contact + account — first impressions matter".